Copying a plugin's name from a list is more dependable than typing it. In Claude Code that list is on the **Discover** tab of the `/plugin` panel, which opens inside a running session. Go there when an install stops and offers no hint about refreshing the marketplace, the catalog plugins come from. In that case the name is the likeliest problem behind the error `Plugin "<name>" not found in marketplace "<marketplace>"`.